A schema that demands a list for each message's attachments will reject valid Claude Enterprise chat data from the Compliance API, because the value may be `null`. A user message from Get chat messages can have this shape:

```json
{
  "role": "user",
  "files": null,
  "generated_files": null,
  "artifacts": null
}
```

Other fields are trimmed here. The type to model is "array or `null`", and it applies to all three fields that list a message's files and artifacts: `files`, `generated_files` and `artifacts`.